Deciding whether to add `await` before `raw.parse()` is part of upgrading the `anthropic` Python SDK to 1.x, and looking only at the surrounding function is not a reliable test. Two clues answer the question. One is whether the `.with_raw_response...(...)` call that produced `raw` is itself awaited. The other is the client's class: when it is `AsyncAnthropic` or another `Async*` platform client, `raw` is an `AsyncAPIResponse` and the `await` is required.